While reviewing a failed Claude Cowork session in his log tool, Tomás sees timings and tool names, but not what the user typed or what Claude answered. He manages devices for an engineering consultancy and suspects the feed is misconfigured.

It is working as designed. In current versions of Claude Desktop, OpenTelemetry monitoring for Cowork (Team and Enterprise plans) sends metadata only. Prompt text, Claude's responses, and tool inputs are off until content capture is turned on. The switch is a device policy named `otlpContentCapture`, which Tomás deploys with his device management tool. It affects Cowork sessions started from Claude Desktop, local or in the cloud; sessions started on the web or in the mobile app and scheduled cloud tasks remain metadata only. With capture on, events should pass through a collector that meets the organization's policies for logging that content.